Lucia builds a web dashboard whose test scripts pull code from GitHub, install packages from npm, and call her company's API at `api.example.com`. Claude Code runs these scripts in its sandbox, and she wants those three destinations approved ahead of time, with the API limited to port 443.

She can write all three into `sandbox.network.allowedDomains`, the Claude Code setting that pre-allows outbound domains for sandboxed commands, in her `settings.json`:

```json
{
  "sandbox": {
    "network": {
      "allowedDomains": ["github.com", "*.npmjs.org", "api.example.com:443"]
    }
  }
}
```

Each entry shows a different form. `github.com` has no port, so it allows that exact host on every port. `*.npmjs.org` uses a wildcard to allow every npm subdomain. `api.example.com:443` carries a port suffix, which limits that API host to port 443 only.